Claude Models on Google Cloud comes in Anthropic managed and Google managed forms, and both give streaming refusals the status Available in the Messages API for all models. Microsoft Foundry has the same entry. A streaming refusal occurs when a safety classifier stops a Claude response while it streams, which ends the stream with `stop_reason` `"refusal"`. On these three platforms the Messages API is the only API listed for the feature, and Managed Agents doesn't appear.